You wrote an allow rule, the classifier approved the action, and Claude Code still asks before sending a file from your computer to a connector. That is expected in auto mode when the destination is any connector besides Google Drive, Gmail, or Microsoft 365 and Claude is sending a file there for the first time. The check applies per connector, so each new one brings its own prompt on its first file transfer.